**Troubleshooting: a Claude API app can't use an MCP server's resources**

**Symptom.** A company's MCP server offers its product manuals as resources, which are pieces of data such as documents. Staff can attach the manuals in Claude Code and in the Claude app. The developers then build a customer-support app with the Claude API, connect it to the same server through the MCP connector, and find that Claude can't read the manuals there.

**Cause.** Support for resources and for prompts (saved messages) varies by app. Claude Code and the Claude app support tools, resources, and prompts. The MCP connector is a beta feature of the Claude API that handles the connection to an MCP server for you, and an app that connects through it can currently use only tools. The manuals are resources, so this app cannot use them.

**Fix.** Add a tool to the MCP server that returns a manual. When an app reaches the server only through the MCP connector, every piece of data that Claude needs has to be offered as a tool. Claude reads each tool's description and calls the tool when a task needs it, so the new tool becomes the way Claude gets a manual's text while answering a customer.

**A parallel case.** A room-booking server may hold event agendas as resources. If the company builds its own booking app on the MCP connector, that app can't use those resources, and the developers add a tool that returns an agenda.

**Prevention.** Check which apps will connect to an MCP server before deciding how to offer its data.